**The volunteer tester loses more than expected**

To try out a new logout tool, a developer at a kitchen-appliance maker asks a teammate to volunteer, assuming that only the small R&D organization is affected. Afterwards the teammate is also logged out of the sales organization and of the individual plan that he uses at home.

That reach is how the Claude Enterprise Admin API member sign-out works (`POST /v1/organizations/users/{user_id}/sign_out`, in beta). Three things belong to the person's Claude account and not to any organization: sign-in sessions, trusted devices (those registered for sensitive actions), and push-notification registrations. They end everywhere, across the person's other organizations and any individual plan.

OAuth tokens are the single exception: only those issued for the calling organization end. Volunteers should be told this beforehand. They keep their seat and role and can sign in again right away, but must register each trusted device again.